# Argument maps of a research literature in Claude

A researcher can understand every paper in a stack one at a time and still lose sight of the field as a whole. Somewhere around the twelfth paper it becomes hard to remember which studies build on earlier ones, which contradict each other, and what each group of authors assumes without arguing for it. This is the situation in which it helps to have Claude draw a literature map.

Claude can read a set of papers in the middle of a conversation and draw the structure of their arguments inline, within the conversation itself. The map has three parts:

- **Clusters** are groups of papers that make the same kind of claim. Each cluster is effectively a camp in the debate.
- **Tension lines** connect camps that disagree.
- **Cluster panels** give detail on one camp, including what it is missing.

Grouping by claim is what separates this map from a keyword tree, which would file papers under their subjects. When Claude clusters by argument, the picture shows the debate, so two papers about the very same subject can land in opposing camps. That split is what the reader wants to see.

Each cluster panel has a blind-spot section. It holds Claude's reading of what the camp consistently undertheorizes, meaning the questions its papers tend to leave thin or unexamined. A person who has spent a long time inside a literature stops noticing gaps of this kind, which is why having them listed camp by camp is useful.